The Agent SDK runs Claude Code programmatically, so that code drives it. It is aimed at CI/CD and automation. After building custom subagents, the specialized assistants that handle particular tasks in Claude Code, the Agent SDK is a related feature to explore when Claude Code should operate as part of a pipeline or an automated process.